**Output token management levers on the Claude API**

The Claude Cookbook guide "Cost Optimization on the Claude API", published August 9, 2026, names three levers for managing output tokens. The first is `max_tokens`, a hard ceiling on tokens generated in one response, which caps runaway responses. The second is prompt shaping: specifying the exact output shape in the prompt so that normal responses shrink. The third is a stop-sequence sentinel, a marker string registered in `stop_sequences` that halts generation in cases where the right answer is to bail out early.